Performance and biases can shift when an already pretrained language model is trained on additional data, because the model takes on the patterns of whatever dataset it is given. That same mimicry is what allows the model to be adapted to one domain, one task, or one style of writing. Anyone considering it should weigh both the dataset and its likely effects with care. The process is named fine-tuning, and it is not currently available through the Claude API.